Naming a vendor to illustrate a point about the Model Context Protocol (MCP) specification is acceptable, while promoting that vendor's product or service is not. Relevance to the specification is the only ground for bringing a vendor up, and marketing is ruled out. This rule applies on the MCP Contributor Discord, where contributors discuss the protocol and its design.